Certificate Transparency, the Go module checksum database, and Anthropic's beta log of Access Transparency events share one design for exposing tampering. The operator never edits old entries, and after each round of growth it signs a Merkle tree hash over everything recorded up to then. That signed statement is a checkpoint. Anyone holding one can demand proof that the entries it covered are still present, unchanged and in order, so detection depends on having kept a checkpoint that covered the entry in question. The design is called a transparency log.